**Before and after: making a thin prompt stronger**

*People keep telling me to "be more specific" with Claude. Could someone show an actual rewrite?*

Anthropic's prompting best practices for current Claude models give this pair. The less effective prompt names the deliverable and stops:

```text
Create an analytics dashboard
```

The more effective one keeps that request and adds how far to take it:

```text
Create an analytics dashboard. Include as many relevant features and interactions as possible. Go beyond the basics to create a fully-featured implementation.
```

The two added sentences state the ambition. One asks for breadth of features and interactions, and the other asks for a full implementation. When you want more than a task strictly requires, write that wish into the prompt instead of leaving the model to infer it.